`gateway.image` and `tunnel.client.image` are the Helm keys that direct the Claude Enterprise MCP tunnel stack to images in a private registry. For plain copies of the release, give each key only a `repository`, so that the chart's digests apply:

```yaml
gateway:
  image:
    repository: <your-copy>
tunnel:
  client:
    image:
      repository: <your-copy>
```

List your pull Secret under `imagePullSecrets` too. One case differs: images that you built for a forward proxy also need `digest` set under these keys.